`rbac_group_ids` is an optional field of the Admin API's `POST /v1/organizations/invites` request for Claude Enterprise. It holds group IDs, each prefixed `rbac_group_`, and the invited person is assigned to those groups on accepting. Since joining a group can grant the permissions attached to its roles, a non-empty list requires the key to have `write:rbac_groups` in addition to `write:members`.

```python
client = anthropic.Anthropic()

invite = client.organization.invites.create(
    email="newhire@example.com",
    role="managed",
    rbac_group_ids=["rbac_group_01UvWxYzAbCdEfGhIjKlMn"],
)
```

The example uses the Python SDK.